Kofi's team keeps shared helper agents in a separate tooling repository. He works in his trusted app repository and brings the tooling folder into Claude Code with `--add-dir`. Servers defined inside his app's own agent files connect fine, but those inside the shared files never do.

Trust doesn't carry over here. Claude Code loads an inline MCP server, one defined in a subagent's `mcpServers` field, only after the folder the agent file came from is trusted. An `--add-dir` directory outside the trusted workspace's repository needs its own trust entry, because its `.claude/agents/` files don't inherit the workspace's trust.

Kofi therefore has to trust the tooling folder separately. Until he does, Claude Code skips every inline server in those files and writes the exact `projects["<path>"].hasTrustDialogAccepted` key for `~/.claude.json` to the debug log, which shows the entry that is missing.